**Q: What does "remote" refer to in `org_cowork_remote_enabled`?**

It refers to running Cowork in the cloud, meaning that members run Cowork sessions in Anthropic-hosted remote environments. In the Claude Compliance API, `org_cowork_remote_enabled` records that this was enabled for the organization, which allows members to run such sessions. Its counterpart, `org_cowork_remote_disabled`, records that it was disabled, after which members can no longer run Cowork sessions in those hosted environments.

To see both directions of the change, pass the two names in the `activity_types[]` parameter of `GET /v1/compliance/activities`. Cowork as a whole has its own separate pair, `org_cowork_enabled` and `org_cowork_disabled`.